When a developer gives no answer about where a new commerce agent should run, it is scaffolded as a standalone service on the Messages API runtime, keeping sessions in the in-memory store from the anthropics/commerce-agents reference and carrying a TODO that points to the app's real store. The Agent SDK and Managed Agents are the other two paths on offer. Language decides how the reference code arrives: imported as packages in Python, ported for everything else. These choices come from the interview run by `/scaffold-commerce-agent` in the commerce-builder plugin.